After rewriting the system prompt for a bicycle shop's repair-booking agent, a developer wants to know whether it now asks for the bike type first. Her habit is to write a throwaway script that sends a message and prints whatever comes back, and she edits it after each change.

The Claude Console has an inline session runner that replaces such a script. It is part of the beta agent builder for Claude Managed Agents. Once the agent is configured, she starts a test session directly, sends messages such as "My brakes squeak," and watches the event stream, all without leaving the page. This is the fastest way to check that a system prompt and tool selection produce the expected behavior. If the agent skips the question, she edits the prompt in Console and tests again.